**Our MCP server just got listed in Claude's Connectors Directory. How do we apply to have Claude recommend it to people during chats?**

No application is needed. The feature you mean is Suggested Connectors: recommendations that Claude shows inside a chat when a connector is relevant to the user's task. Every entry in the Connectors Directory is included automatically, so your listing already makes your connector eligible. Eligibility is tied to relevance, which means the suggestion appears when your connector fits what the user is trying to do. One limit applies: in chat on Team and Enterprise plans, Claude suggests connectors from the ones the user's organization has added.